`404` from the Claude Tag API is the expected answer to a repeated `DELETE`, which is safe to send: the resource is already gone. On a Bundle credential's ID, the same status can have another cause, namely that a person replaced the credential's secret in claude.ai. The Claude Tag API manages Claude Tag in Slack and is a beta available to Claude Enterprise organizations only.